History, Mailbox and Messages.Attachments are three Zoom Mail groups that each hold a single read endpoint in the granular OAuth scopes reference of the Zoom plugin, in Anthropic's knowledge-work-plugins repository. Listing the history of events for a mailbox uses `email:read:history`. Getting the mailbox profile uses `email:read:profile`. Getting a specified attachment for an email uses `email:read:attachment`. Each of the three scopes is also listed with an `:admin` suffix.